**Q: I subscribed to an MCP webhook and got several fields back. What does each one mean?**

A successful `events/subscribe` response in the Model Context Protocol (MCP) Events extension (SEP-3415, created 2026-10-05, status Final) looks like this:

```json
{
  "resultType": "complete",
  "id": "sub_a3f1c8e2b0d49f7e",
  "refreshBefore": "2026-02-19T16:30:00Z",
  "cursor": "cursor_start_001",
  "truncated": false
}
```

- `resultType` is `"complete"`.
- `id` is a handle for the subscription that the server derives.
- `refreshBefore` is the server's authoritative grant of when the subscription expires, and `null` means no expiry.
- `cursor` is a safe-to-persist watermark that advances your position even if no events arrive before the next refresh. It is `null` for event types without replay.
- `truncated` is `true` if delivery started later than the cursor you supplied.